A front-end team has moved its codebase to version 4 of the zod library. When they add an older release of the Claude Agent SDK for TypeScript, it declares a need for zod 3, and one developer proposes downgrading the whole project.

Upgrading the SDK is the simpler path. zod is a peer dependency of the SDK, meaning the application supplies the package itself. Version 0.1.10 added zod `^3.24.1` as that peer dependency. Version 0.1.71 added zod `^4.0.0` as an option in addition to `^3.24.1`, so that release accepted either range.

The team installs SDK 0.1.71 or later and keeps zod 4. From 0.1.10 until 0.1.71, the declared range was `^3.24.1`, which explains the mismatch they saw with the older release.